**Questions and Answers About the Small Business Plugin for Claude**

*What is it?*
Small Business, also called Claude for Small Business, is a plugin in the Claude marketplace. It supplies owners with 43 pre-built workflows that are ready to run, some for running the business and some for growing it, inside the tools the owner already uses.

*Must an owner memorize commands?*
No. Running a command is one option, and describing the job in plain English is the other; Claude does the work in both cases. Growth requests can be as informal as "turn this into a proposal," "plan next week's content," or "win back customers who stopped buying."

*What if none of the 43 workflows matches a recurring task?*
The `build-agent` skill takes a task the owner keeps doing by hand, a weekly chore for instance, and turns it into a named, reusable skill. It learns by watching the owner do the task once or by listening to a description of it. The new workflow can be run by name or placed on a schedule.

*Will the output look like the owner's business?*
That is the job of `brand-style`, which sets and updates the owner's brand look and output preferences and can capture the brand from a pasted website link. Every page and document from the plugin then follows those settings automatically.

*Can Claude send or pay something without permission?*
Each workflow starts in approval mode, in which Claude only drafts and stages. Nothing sends, posts, or pays until the owner approves. An owner who trusts a workflow can later let it run on its own schedule.